An organization's progress toward Enterprise Frontier Safeguards (beta, Claude Platform) can be read from button text. A company that still has to apply sees **Apply** on the feature's card in the Verification Portal. One that has applied and is waiting for the decision sees **View** on the same card. If you can't sign in to the portal, or you lack access for no reason you can identify, your Anthropic account team or support is the contact. Once the organization has access, the Claude Console's Programs page lists the feature with a **Configure** button.